**Troubleshooting: validation error from a Claude API tool result that contains search results**

*Symptom.* A custom search tool returns `search_result` blocks, the Claude Messages API content type that lets Claude cite your documents, and the follow-up request fails with a validation error. The `content` array of the `tool_result` looks like this:

```json
[
  { "type": "text", "text": "These plans are billed monthly." },
  {
    "type": "search_result",
    "source": "https://docs.company.com/pricing",
    "title": "Pricing Plans",
    "content": [{ "type": "text", "text": "Starter is $10 per user per month." }],
    "citations": { "enabled": true }
  }
]
```

*Cause.* A tool result cannot blend search results with other block types. The presence of a single `search_result` obliges all sibling blocks to be `search_result` too, and the leading `text` block breaks that requirement.

*Fix.* Move the supporting sentence into the `content` array of one of the search results. In that position Claude can also cite it.

```json
[
  {
    "type": "search_result",
    "source": "https://docs.company.com/pricing",
    "title": "Pricing Plans",
    "content": [
      { "type": "text", "text": "These plans are billed monthly." },
      { "type": "text", "text": "Starter is $10 per user per month." }
    ],
    "citations": { "enabled": true }
  }
]
```

*A case that looks similar but is valid.* When the search finds nothing or fails, the tool result has no search results in it, so plain text is allowed and is the recommended reply. Return a block such as `{"type": "text", "text": "No results found."}` instead of raising an error. Claude tells the user about the empty result, and the conversation carries on.

*Another error to rule out.* If the block types are already uniform, compare the citation settings. All search results in a request must have citations enabled, or all must have them disabled. One mismatched block causes an error.